**Why the Claude Data beta settings may be missing**

An admin looking through Organization settings > Artifacts for the controls over Claude Data's beta features won't see them while the Data template is turned off. With Data on, two settings show beneath it in Templates: Certified queries and Live sharing. A Team organization starts with the pair enabled, and an Enterprise organization starts with them disabled.